# Troubleshooting the Claude Desktop on 3P configuration window

These entries apply to the in-app window that configures Claude Desktop for third-party inference.

**The account menu has no Setup entry.** The account menu at the bottom of the sidebar normally lists **Setup** after the app starts on a configuration you applied. It omits the entry when a managed profile or a bootstrap server is supplying the configuration. The other route to the window is **Developer → Configure Third-Party Inference…**.

**The Developer menu is missing.** Choose **Help → Troubleshooting → Enable Developer Mode** once more, and Developer Mode will then remain on. If that item is missing too, check whether the configuration sets `developerModeEnabled` to `false`, which hides both the item and the menu.

**The window opens, but nothing can be edited.** A managed profile on the device sets at least one key other than app-behavior keys, so the window is read-only and displays the deployed values. Build new configurations on a device that has no such profile.

**You need the deployed settings in the Enterprise Admin Console.** In read-only mode, the **Export** menu offers **JSON config (redacted)**, a file made for that import. The option needs Claude Desktop 4.23118.0 or later.

**Test connection does not send a test request.** The **Test connection** button normally sends one to your endpoint, but not with some credential kinds of the **Vertex AI** provider, nor with in-app Google sign-in for Claude Models on Google Cloud (Anthropic managed). Send a message to verify the connection in those setups.